Priya edits a trade newsletter for commercial bakers. She has an afternoon to write a piece on flour price trends, and she will not print a claim that she cannot trace back to where it came from. She needs depth, she needs it quickly, and she needs a way to check each finding.

Claude's Research feature suits this job. Research, in which Claude carries out multiple searches that build on one another, produces thorough answers in minutes. Those answers include citations that are easy to check, so Priya can verify what Claude found before she relies on it in print.

To use it, she needs a Pro, Max, Team or Enterprise plan and web search switched on. She turns on Research from the "+" button at the bottom left of the chat in Claude on the web, Claude Desktop or Claude Mobile, and then asks about flour prices.